A website that draws its content from Agility CMS has to fetch content and pages, then render components, linked lists, images and rich text, and it may also involve caching and revalidation on publish. Whether such a front end is being built or needs fixing, the Agility CMS plugin in the Claude marketplace covers these tasks with the skill named build-frontend.